**Recipe: an allowlist rule for paused tool calls in Claude Managed Agents (Go SDK, beta)**

**Problem.** A Go program streams a Claude Managed Agents session, and the team wants paused tool calls settled by a list of tool names whenever an operator is present.

**When it applies.** A call pauses when its stream event has `EvaluatedPermission` equal to `anthropic.BetaManagedAgentsAgentEvaluatedPermissionAsk`. That happens under `always_ask`, and it also happens under `auto` if the call got no determination. An agent that never uses `always_ask` can therefore still pause.

**Step 1: write the check.** `approve` belongs to the application. It takes the stream's union event and returns a `bool`, drawn from a person's answer or from a rule such as this one. `attended` and `allowed` are the program's own variables, and an unattended run is always refused.

```go
func approve(e anthropic.BetaManagedAgentsStreamSessionEventsUnion) bool {
    if !attended {
        return false
    }
    tool, ok := e.AsAny().(anthropic.BetaManagedAgentsAgentToolUseEvent)
    return ok && allowed[tool.Name]
}
```

**Step 2: start from deny, then send.** Here `current` is the event from `stream.Current()` that carries the `ask`.

```go
result := anthropic.BetaManagedAgentsUserToolConfirmationEventParamsResultDeny
if approve(current) {
    result = anthropic.BetaManagedAgentsUserToolConfirmationEventParamsResultAllow
}
if _, err := client.Beta.Sessions.Events.Send(ctx, session.ID, anthropic.BetaSessionEventSendParams{
    Events: []anthropic.BetaManagedAgentsEventParamsUnion{{
        OfUserToolConfirmation: &anthropic.BetaManagedAgentsUserToolConfirmationEventParams{
            ToolUseID: current.ID,
            Result:    result,
        },
    }},
}); err != nil {
    panic(err)
}
```

**Discussion.** The `if approve(current)` block only changes a variable, and the `Send` call stands outside it. A tool that is missing from the list thus produces a confirmation event too, identical in shape to an approval and carrying the deny value in `Result`. `ToolUseID` is the `ID` of the event that paused.